**Where does the API key go when I set up the Python client for Skills?**

*Question:* I'm new to this. Do I paste my Anthropic key straight into the notebook cell, or is there a tidier pattern?

*Answer:* Keep it in a `.env` file, as the Claude Cookbook notebook "Claude Skills for financial applications" (October 15, 2025) does with the Anthropic Python SDK. It loads the file with `load_dotenv`, reads `ANTHROPIC_API_KEY` with `os.getenv`, raises a `ValueError` when the key is missing, and then creates the client:

```python
import os
from pathlib import Path
from anthropic import Anthropic
from dotenv import load_dotenv

load_dotenv(Path.cwd().parent / ".env")
API_KEY = os.getenv("ANTHROPIC_API_KEY")
if not API_KEY:
    raise ValueError("ANTHROPIC_API_KEY not found. Please configure your .env file.")
client = Anthropic(api_key=API_KEY)
```

In this code the `.env` file is read from the parent of the current working directory.